**Q: Can I hammer a tool with concurrent calls over a connection I already have open in mcpdo?**

Yes. In `mcpdo`, the MCP Inspector's experimental connection client, `tools/call --load` runs the load mode of the one-shot CLI (`mcp-inspector --cli`) against an open connection. The flags, defaults, thresholds and summary fields are the same.

```bash
# 20 calls in flight for 30 seconds
mcpdo @my-server tools/call search query:=mcp --load --load-concurrency 20 --load-duration 30
```

The run takes place inside the background daemon, `mcpdod`, so later commands on the same connection wait for it. Pressing Ctrl+C cancels the in-flight calls and prints no summary, so let the run finish if you want the numbers.